The launch-watcher agent in Anthropic's claude-for-legal product-legal plugin reports in a dated digest titled "Launch radar". Its first group, "Likely needs review", lists tickets with their ship date and the reason for the flag: a matched calibration pattern, an AI flag, or a privacy keyword marked "PIA likely required" (PIA being a privacy impact assessment). "Already reviewed (FYI)" counts tickets with legal sign-off. "On the calendar but looks fine" counts UI, infra or copy changes with no legal trigger. When nothing needs review, the agent is to give a short all-clear.